Writing a setup checklist for a climbing gym's membership assistant, a developer ends up with a jumbled list: get a token, start containers, upload a certificate, point the Claude agent at the gym's internal MCP server. She wants to sort it by where each task happens.

An MCP tunnels deployment on Claude Platform (research preview) splits into two halves. A tunnel routes traffic to MCP servers in a private network, and its Claude Console half has four tasks:

- Create the tunnel.
- Register the CA certificate.
- Retrieve the tunnel token.
- Attach the upstream MCP servers, meaning the gym's own servers, to an agent.

The other half happens inside the gym's network, where she runs the tunnel stack, the software that dials in with the token. It is deployed with either Helm or Docker Compose.